**Using AWS credentials to read a telemetry destination's workspaces**

Someone working on Claude Platform on AWS reads a telemetry destination's workspace list with a SigV4-signed curl request. The command draws on a region, an access key ID and secret, a session token, the `$ANTHROPIC_AWS_WORKSPACE_ID` value, and the destination's `tdst_...` ID in `$DESTINATION_ID`:

```bash
curl https://aws-external-anthropic.$AWS_REGION.api.aws/v1/organizations/telemetry_destinations/$DESTINATION_ID/workspaces \
    -H 'anthropic-version: 2026-10-21' \
    --aws-sigv4 "aws:amz:$AWS_REGION:aws-external-anthropic" \
    --user "$AWS_ACCESS_KEY_ID:$AWS_SECRET_ACCESS_KEY" \
    -H "x-amz-security-token: $AWS_SESSION_TOKEN" \
    -H "anthropic-workspace-id: $ANTHROPIC_AWS_WORKSPACE_ID"
```

That is the AWS form of the beta endpoint List Telemetry Destination Workspaces.